Anthropic Sandbox Runtime (srt) on Linux uses bubblewrap, which can deny a path only by mounting over it. A `denyWrite` path that is absent under a writable directory therefore first gets a mount point: an empty, read-only file, or an empty directory for a missing intermediate component. It is visible on the host for as long as a sandbox is alive and is removed afterwards. Host tools see the path as existing, so a denied lockfile such as `.git/config.lock` makes `git config` report "could not lock config file".